Accountants using Priya's MCP client complain that linked documents show up as cryptic labels such as `q3_rev_final`. She wants friendly wording on screen without breaking the code that refers to those labels.

A `ResourceLink` in the Model Context Protocol (MCP) schema, version 2026-07-28, separates the two jobs. The required `name` is for programmatic or logical use. The optional `title` is for UI and end-user contexts, written to be understood even by people unfamiliar with domain-specific terminology.

```json
{
  "type": "resource_link",
  "uri": "file:///reports/q3_rev_final.csv",
  "name": "q3_rev_final",
  "title": "Third-quarter revenue"
}
```

Priya's client should show `title` when it exists and fall back to `name` when it does not. A `Tool` is the exception: when it has no `title`, its `annotations.title`, if present, takes precedence over `name` for display.